**Q: How many ways can a Claude Managed Agents session authenticate to an MCP server through a vault, and must I pass the token to the agent myself?**

Vaults (the beta per-user credential stores in Claude Managed Agents) offer three MCP credential types:

- `mcp_oauth`, for servers that use OAuth 2.0
- `static_bearer`, for servers that accept a fixed token
- `wag`, short for workload authorization grants

All three are keyed by `mcp_server_url`. You don't hand anything over yourself: when the agent connects to a server at that URL while the session runs, the token is injected automatically.

`wag` differs from the other two. You store no token for it, and the agent calls an OAuth-protected server under its own identity instead of as a user.